**What applies to a Plugin that has no setting of its own?**

Grace coordinates tooling for a newsroom. Several Plugins in the paper's shared plugin marketplace were never given an individual installation setting, and she wants to see what they fall back to.

The answer is `default_installation_preference`, a read-only attribute on each item of the `anthropic_beta_plugin_marketplaces` data source in the public-beta Anthropic Terraform provider. For an organization plugin marketplace, it is the organization-wide setting that every Plugin in it gets when the Plugin has no setting of its own. Its value is `required`, `auto_install`, `available` or `not_available`.

```hcl
data "anthropic_beta_plugin_marketplaces" "org" {
  owner_type = "organization"
}

output "defaults" {
  value = { for m in data.anthropic_beta_plugin_marketplaces.org.items :
    m.id => m.default_installation_preference }
}
```

A member's personal plugin marketplace has null here. A value the API does not yet name is returned as stored, so her checks should allow for strings beyond those four.